A backend that wants to end a Zoom RTMS media stream on its own initiative can request a graceful close. The Zoom plugin for Claude, a partner-built plugin in the anthropics/knowledge-work-plugins repository, shows this optional step in its RTMS lifecycle document. The backend looks up the signaling socket for the stream, returns if none exists, and otherwise sends message type 21:

```javascript
function closeStream(streamId) {
  const signalingWs = signalingConnections.get(streamId);
  if (!signalingWs) return;

  signalingWs.send(JSON.stringify({
    msg_type: 21, // STREAM_CLOSE_REQ
    rtms_stream_id: streamId
  }));
}
```

Type 21 is named `STREAM_CLOSE_REQ`. The reply to wait for is `STREAM_CLOSE_RESP`, and the sockets are then torn down in the normal way.